`ant apply --lock-file <path>` overrides how the `ant` CLI finds its lockfile, the file that tracks the Claude API resources your files created. By default the command searches upward from the current directory; with the flag it uses the path given. Each organization or workspace should have a lockfile of its own, since `ant apply` refuses one whose organization or workspace differs from that of your credentials.

```bash
ant apply --lock-file <path>
```